**Feature Development Plugin best practices**

Anthropic's Feature Development Plugin lists five best practices for its `/feature-dev` workflow:

1. Use the full workflow for complex features, since the 7 phases ensure thorough planning.
2. Answer clarifying questions thoughtfully, because Phase 3 prevents future confusion.
3. Choose architecture deliberately, as Phase 4 gives options for a reason.
4. Don't skip code review, because Phase 6 catches issues before they reach production.
5. Read the suggested files, which Phase 2 identifies as key to understanding context.